`k12-lesson-plan-creation`, an Anthropic skill in the anthropics/k12-teacher-skills repository, defines the social studies exit ticket (the closing, evidence-based answer to the lesson's supporting question) separately for middle and high school. In grades 6–8 it is a short constructed response of 1–2 paragraphs, based on evidence, that may include a claim plus two pieces of evidence. In grades 9–12 it is a claim with cited evidence and reasoning that acknowledges complexity, sized to the minutes remaining.